Around every turn of a yoga studio's class-booking bot sits a try/except block. If the API declines to hold the conversation server-side, the block rebuilds the request and sends the whole history the ordinary way.

Anthropic's SDK helper for message threads (beta, Messages API) has that fallback built in. The API can refuse threads, for example for an organization with HIPAA readiness enabled, and by default the resulting `thread_unsupported_request` error reaches the application. A helper created with `"continue_unthreaded"` instead sends that turn and all later ones without the `thread` field. Python (`anthropic` 2.2.0 or later) names the option `unsupported_request_behavior`, and TypeScript (`@anthropic-ai/sdk` 1.2.0 or later) names it `unsupportedRequestBehavior`.

```python
import anthropic

client = anthropic.Anthropic()
thread = client.beta.messages.thread(
    model="claude-opus-5-6",
    max_tokens=16000,
    system="You book classes for a yoga studio.",
    unsupported_request_behavior="continue_unthreaded",
)
```